A tech lead at a logistics company has been asking engineers to paste Claude's proposed steps into a shared folder before approving them. People forget, and she wants the copy made automatically.

A Claude Code hook on the `ExitPlanMode` tool fits. That tool presents a plan and asks the user to approve it before Claude leaves plan mode. Claude writes the plan to a file first, so a `PreToolUse` hook, which runs before the call, receives two useful fields in `tool_input`: `plan`, the content in Markdown, and `planFilePath`, the location of the file.

```json
{
  "plan": "## Refactor auth\n1. Extract...",
  "planFilePath": "/Users/.../plans/refactor-auth.md"
}
```

Her script can save either the text or the file. It should not rely on a third field, `allowedPrompts`, an array shaped like `[{"tool": "Bash", "prompt": "run tests"}]`. That field is deprecated: Claude Code accepts it but ignores it.